Rebranding week at a logistics group touches two products that accept Claude account login. A customer portal belongs to a Claude Console organization that Anthropic invoices. A warehouse rota tool, in a separate organization without invoiced billing, admits only that organization's members. The project lead worries about both logins during the rename.

Normally in Sign in with Claude, a beta feature, a new name, logo, or homepage saves at once and sends a live OAuth app back to review. These two apps work differently.

For the portal, invoiced billing means changes need no review at all. For the rota tool, a change can still be reviewed, but members can sign in while that review runs. The risk for a members-only app lies in opening it to other people, which can block members until Anthropic approves it.